**`ResultMessage.total_cost_usd` is optional in Python (Claude Agent SDK)**

`ResultMessage.total_cost_usd` in the Python Claude Agent SDK holds the estimated cost of a `query()` call's steps so far, and it's typed as optional. Code should confirm that it isn't `None` before reading it. A short way to do so is to fall back to zero with `message.total_cost_usd or 0`. The value is a client-side estimate rather than authoritative billing data.

```python
if isinstance(message, ResultMessage):
    print(f"Running total: ${message.total_cost_usd or 0}")
```